**I exported my admin token to `ANTHROPIC_AUTH_TOKEN`, but the Claude SDK seems to keep using my API key. Doesn't the token take priority?**

It's the other way around. As long as `ANTHROPIC_API_KEY` is set, both the SDK and the `ant` CLI send that key and leave the token in `ANTHROPIC_AUTH_TOKEN` unused. To call the Admin API with your `org:admin` access token, clear the key variable in that shell:

```bash
unset ANTHROPIC_API_KEY
```

With the key gone and the token exported, every call that the SDK or the `ant` CLI makes from that shell carries the token. The CLI's active profile makes no difference there: the exported token is sent whichever profile is active.